Claude Opus 4.8 tends to favor reasoning over calling tools, and in most cases this yields better results. The effort parameter, which trades intelligence against token spend, is a useful lever when you want more tool usage, especially in knowledge work. At `high` or `xhigh` effort, the model uses tools substantially more in agentic search and coding.